**Q: If Opus 4.7 decides for itself how much to think, how do I nudge it one way or the other?**

Prompt for it directly. Claude Opus 4.7 uses adaptive thinking, in which the model chooses from context when to think more, and Anthropic's April 16, 2026 guidance offers sample wording for both directions. For more thinking, try something like:

"Think carefully and step-by-step before responding; this problem is harder than it looks."

For less thinking, try something like:

"Prioritize responding quickly rather than thinking deeply. When in doubt, respond directly."

Anthropic attaches a warning to the second prompt: you will save tokens, but you may lose some accuracy on harder steps.